An agent whose accumulated input runs to several hundred thousand tokens needs a model with room for all of it. A window of one million tokens fits such a run, and two models offered that size when the Claude Cookbook published its context engineering notebook on March 20, 2026: Claude Opus 4.6 and Claude Sonnet 4.6. A large window does not remove context rot, the drop in recall accuracy as the token count grows.